A typo in `grant_type` sends a crossword-making app's error handler into a branch nobody wrote: the reply has no readable error name. Claude Platform OAuth (beta; subject to change) can answer in another format, possibly not JSON, from its pushed authorization request (PAR) and token endpoints. This happens on rate limiting, an outage, an unknown `grant_type`, or a parameter that's too long. A response without a string `error` is handled by status, and the first matching rule wins, as in this Python sketch:

```python
def action(status, is_refresh):
    if is_refresh:
        return "refresh-failure handling"
    if status == 501:
        return "stop"  # Anthropic turned the endpoint off
    if status == 429 or 500 <= status <= 599:
        return "retry with backoff"
    return "fix the request"
```

Order matters: refreshes follow their own handling whatever the status, and `501` is excluded before the `5xx` rule.